**Q: My script for the Compliance API's Code Artifacts list only sets the auth header so far. I know there's a version header too, but which date goes in it?**

Use `anthropic-version: 2026-10-21`. That is the value in Anthropic's example request for List Code Artifacts, the Compliance API endpoint at `GET /v1/compliance/apps/code/artifacts` that lists Artifacts owned by organizations under the parent organization. The complete call sends the version header together with the bearer token:

```bash
curl https://api.anthropic.com/v1/compliance/apps/code/artifacts \
    -H 'anthropic-version: 2026-10-21' \
    -H "Authorization: Bearer $ANTHROPIC_COMPLIANCE_API_KEY"
```

The version travels as a request header named `anthropic-version`, with a string value, and it is not one of the endpoint's query parameters. `ANTHROPIC_COMPLIANCE_API_KEY` is the environment variable that holds your Compliance API key.